Byte-for-byte eval checks on rendered strings confirm that fees, disclosures, and other regulated text appear exactly as approved. In this design the wording never comes from the model, which only picks the product to disclose; every word is drawn by the server from approved copy. Fee fields are also on the merchant agent's list of protected fields, leaving neither side of the counter able to alter or paraphrase them. The pattern is described in Anthropic's September 2, 2026 commerce agents guide by Ali Shazal and Matthew Koen.